A repository scan spread over many agents should still produce a result if the agent assigned to one module fails, and the reader of that result should be able to see which module went unscanned. Claude Managed Agents (beta) lets a developer ask for both in the system prompt of the agent that starts the dynamic workflow run. The wording states that one failing agent must not fail the run, then says how to report the affected item, as in "List a module whose agent failed as not covered."